**How do I get RS256 ID tokens from Sign in with Claude?**

*Our identity service can't verify ES256 at all. How do I make Anthropic sign with RS256, and can I undo it later?*

Make the change in the Claude Console, where you need the Admin role in your organization:

1. Open your app from the OAuth apps page (https://platform.claude.com/customers/oauth-apps).
2. Go to the **Settings** tab.
3. Set **ID token signing algorithm** to **RS256**.
4. Click **Save changes**.

The change is reversible: setting **ID token signing algorithm** to **ES256** switches the app back. Expect the switch to take effect within 2 minutes, and note that Sign in with Claude is in beta.